Owen moved from a bank, where every letter to a law firm opened with a formal salutation, to a media company whose lawyers write short, first-name notes. He worries that drafted check-ins will sound like neither place.

The oc-status skill in the litigation-legal plugin (Anthropic's GitHub repository anthropics/claude-for-legal), which drafts weekly status requests to outside counsel, does not fix one voice. It tells Claude to adapt the tone of each email to the outside counsel directive style, the house manner of writing to outside firms, set in `~/.claude/plugins/config/claude-for-legal/litigation-legal/CLAUDE.md`. The skill's reason is that legal departments differ: some are "dear counsel" formal, while others use first names and bullets.

Owen checks that this `CLAUDE.md` describes his new team's first-name style, since that is what the skill is told to match.